**The Upwork plugin for Claude**

The Claude marketplace on claude.com lists a plugin called Upwork under the tagline "Post jobs, hire talent, or find work". The plugin connects Claude directly to Upwork, and its listing page carries an "Add to Claude" button.

Two kinds of Upwork users are addressed. A client, the party that hires, can use the plugin to search and hire talent, post jobs and manage contracts. A freelancer, the party looking to be hired, can use it to find work, submit proposals and track jobs. The tagline covers both sides: posting jobs and hiring talent are client activities, and finding work is the freelancer's.

The listing also divides the labor between the two systems. In its words, "Claude handles the drafting and matching, while hiring, contracts, and payments stay on Upwork." Claude's share is therefore the writing and the pairing of people with jobs, and Upwork remains the place where the hire, the contract and the payment are handled.

The plugin's functions are exposed as tools, each with a name that begins with the prefix `upwork__` (the word upwork followed by two underscores). Three of them are search tools, and they share the verb `find`:

```
upwork__find_freelancers
upwork__find_jobs
upwork__find_saved_jobs
```

Judging by the names, the first matches the client's task of searching for talent, and the other two match the freelancer's task of finding work.